**A freelancer's readiness check for a bowling alley client**

A freelancer has been hired to let a bowling alley's chat call its lane-availability function. The client hasn't chosen a hosting provider, and the freelancer wants to know what is needed to start and whether the choice could block the feature.

The feature is tool definition for Claude: describing a function in the request's `tools` parameter. The prerequisites are a Claude API key, a working SDK or cURL setup, and familiarity with the tool use overview.

Its status is stable on each of these platforms:

- Claude API
- Claude Platform on AWS
- Amazon Bedrock, including bedrock-runtime
- Claude Models on Google Cloud (Anthropic managed)
- Claude Models on Google Cloud (Google managed)
- Microsoft Foundry

The freelancer can prototype with cURL against the Claude API while the client decides among them.